For three days, an insurance-quote chatbot team on Claude Platform on AWS has retried the same flagged message and received 503 each time. Waiting has not helped.

A single 503 from the Safety Cases API calls for a later retry, but a message read (a request to read a flagged message) that keeps returning 503 needs more. If the workspace has a customer-managed key (CMEK), check that key.

On Claude Platform on AWS, timing is another explanation: a message sent before the workspace started using its safety data bucket can keep returning this error. The team should check when the message was sent relative to that change. If it stays unreadable, investigate it another way, using the Transcript in the workspace's Case bucket where one exists, or the team's own logs.